Amazon S3 holds the bucket for Enterprise Frontier Safeguards (in beta) on Claude Platform on AWS. Choose the cloud account and one of the supported AWS regions before starting; Anthropic recommends `us-east-1`. Some AWS organizations block outside accounts with resource control policies (RCPs). If yours does, ask early for an exception for Anthropic's AWS account.